**Our Claude Desktop on 3P machines use the Locked down profile, yet I see GitHub traffic when developers open Code sessions. Did I misconfigure something?**

That traffic is expected. Even under the Locked down security profile, the most restrictive example configuration for Claude Desktop on third-party (3P), Code sessions make two kinds of outside connection. The app reads pull request status from GitHub, using the user's own `gh` sign-in. It also fetches from the repository's `origin`. Both belong to the profile's remaining traffic, alongside your inference endpoint, your OTLP collector, and `downloads.claude.ai` at session start unless you deploy the offline installer. The profile's empty `allowedEgressHosts` list is part of that same setup, and these Code session connections remain with it.